Bundler and RubyGems manage Ruby packages in the cloud sandboxes of Claude Managed Agents (beta), the isolated Linux containers that Anthropic hosts for `cloud` environments. Three Ruby versions are installed there: 3.1, 3.2 and 3.3. The plain `ruby` command runs 3.3, the default. To move the current shell to a different version, the agent sources that version's `use-ruby-*` script, which is already on `PATH`.